**Why TypeScript requests to Claude on Bedrock land in `us-east-1`**

Requests to Claude on Amazon Bedrock go to `us-east-1` when a TypeScript `AnthropicBedrock` client has no region option and `AWS_REGION` is absent. A region saved in `~/.aws/config` makes no difference here, since the TypeScript SDK ignores that file for the region, unlike its Python counterpart. To use another region, set the `AWS_REGION` environment variable or pass the constructor option `awsRegion`:

```typescript
import AnthropicBedrock from "@anthropic-ai/bedrock-sdk";

const client = new AnthropicBedrock({ awsRegion: "us-west-2" });
```